**We run a lot of campaigns, each with its own subfolder under Content. How do I keep our brand guide in play for all of them in Claude Cowork?**

Create a project from the parent Content folder. With the project made at that level, the brand guide and voice rules stay attached as you move between campaigns.

For a single campaign, it is enough to point Claude at one working folder, such as Content / Spring-Launch, holding the brief, the brand guidelines and two or three top-performing past pieces. The project is the recommended setup once you expect to produce content across multiple campaigns, and the folder to build it from is the parent, Content.